`make demo`, run in `managed-agents/self-hosted-sandboxes/openshell-policy` of the GitHub repository anthropics/claude-quickstarts, begins with a session whose agent is blocked twice by its NVIDIA OpenShell sandbox. Blocked on `example.com`, the agent proposes a read-only rule for curl, and the reviewer service approves it because it lies inside the ceiling, the signed file stating the most network access the agent may ever hold. Blocked next on `api.github.com`, it proposes another rule, which the reviewer rejects as outside the ceiling, giving the prover's counterexample as the reason. The agent reports the refusal.

The reviewer's two terminal lines end:

```
approved (within_ceiling)
rejected (outside_ceiling)
```